After auto mode in Claude Code denies a tool call, a hook (a user-defined handler that runs automatically) can let the model know another attempt is permitted by returning JSON that sets `hookSpecificOutput.retry: true`. Claude Code disregards `retry` if the classifier gave no verdict, even though the event still fires for such denials. The event that handles these auto-mode denials is `PermissionDenied`.